**Q: Zoom Contact Center web embed is broken. What do I check first?**

Start with configuration and leave your code for later. The `contact-center/web` skill in the partner-built Zoom plugin, from Anthropic's knowledge-work-plugins repository, sets this as a hard guardrail: "Validate CSP and allow-list settings before debugging logic." CSP is Content Security Policy, the rules that control which resources a browser lets a page load. Confirm that the CSP and allow-list settings are right, and only then debug the integration's logic. The skill also links `troubleshooting/common-issues.md` and a `RUNBOOK.md` that it describes as a 5-minute preflight and debugging checklist.